A row that you approved can remain listed, with Claude unaware of the action, after you close Claude Code's permissions dialog in the terminal. This happens when approvals for actions blocked by auto mode are mixed: one row marked for later with `Enter`, another marked for retry with `r`. The row left behind is the one marked with `Enter`. There are two remedies on the **Recently blocked** tab of `/permissions`: use `r` for both rows, or approve the leftover row the next time you open it.